**Q: My agent needs to kick off an action inside my own app. What's the mechanism in launch-your-agent?**

The launch-your-agent skill uses Claude Managed Agents custom tools when the agent must trigger something in the founder's own product. A custom tool is declared in `tools[]` with `type: custom`, and that declaration is part of agent creation. The tool's results are returned through an event:

```
user.custom_tool_result
```

In the skill's build kit, the decision comes from the interview question about outputs (Q4), and it lands as the `tools[]` entry plus a note in the founder's interface plan. It shows on the Tools card of the overview page. The skill names CMA_gate_human_in_the_loop as the official example to lift from.